**Q: Our organization is in the Cyber Verification Program. I expect our App Attest app inherits that access, including Claude Mythos models. Correct?**

It doesn't. An iOS or macOS app authenticated to the Claude API with App Attest can call any Claude model that's available to all customers. It can't use relaxed safeguards, and it can't call models that need special access, such as Claude Mythos models.

The reason is that anyone can install your app. The limit therefore holds even when your organization has that access through the Cyber Verification Program or a similar program. For an app built on the Claude for Foundation Models Swift package (beta, requiring the OS 27 betas) with App Attest, pick from the models open to every customer.